Passing a meeting password to the Zoom Meeting SDK for Web requires attention to one letter, because the two views capitalize the parameter differently. The full-page Client View expects a capital W, as in `passWord`. An embedded meeting built with Component View expects every letter in lowercase, so its `client.join()` call takes `password`.

```javascript
await client.join({
  signature,
  sdkKey,
  meetingNumber,
  password,
  userName,
});
```